**Q: How does inventory-planner work out the date something runs out, and does every product get one?**

A: The inventory-planner skill in Anthropic's Small Business plugin divides stock on hand by a daily sales rate, using the higher of the 7-day and 28-day velocities (units sold per day over each window). As an illustration, 60 units selling 4 a day this week and 2 a day over four weeks would be projected to last 15 days, not 30. The reasoning is that being early is cheap, while being late loses the sale. Not every product gets a date: the skill never states one for an item with no reliable velocity. New items with two weeks of history, and items whose sales were interrupted, are flagged by name as "not enough history."